In the configuration file of a translation-agency tool sits an empty slot labeled "extra beta flag." The developer added it because he expects a special opt-in before his agent can talk to project managers during long batch translations.

What he wants is async tools in Claude Managed Agents, which let the agent keep working and respond to messages while tool calls run. The feature is in beta and requires a beta header. Beta headers give access to experimental features and new model capabilities before they become part of the standard API. Just one is listed for async tools:

```text
managed-agents-2026-04-01
```

If the tool already sends that value, the extra slot can be deleted. The switch for the feature itself is a session field, set when the session is created on a supported model such as Claude Sonnet 5.5:

```json
"async_tools": {"type": "enabled"}
```